**Q: Our marketing team is picky about how decks look, and I've always assumed AI-made slides come out generic. Would anything Claude produces in PowerPoint actually look like ours?**

That assumption doesn't match how Claude for PowerPoint is designed to work. With Claude for PowerPoint (also called Claude in PowerPoint), you describe what you need, and Claude generates slides that match your brand guidelines. Your part is the description, such as a request for slides that introduce a new product to the sales team. Claude's part is producing those slides in line with your brand. Both steps take place inside the PowerPoint app, where you can also go on to edit the slide content with Claude.